**Retrospective: the literature survey that took longer than we wanted**

**Background.** Our team runs a survey agent on Claude Managed Agents. It already had a roster of agents when a request arrived to review several hundred papers drawn from many sources. Work of that breadth is what dynamic workflows are meant for: the agent runs many agents in phases as a background job called a workflow run. Dynamic workflows are on for every team.

**What we settled early.** One engineer assumed that the roster would have to be removed first. That was wrong. The setting `workflows: {type: "enabled"}` in the agent's `multiagent` object can be combined with a roster, so we kept ours.

**What we missed at first.** Our dashboard showed nothing about the run. A session streams events back to the client, and our code displayed only the event types that it already knew. Events about a workflow run belong to the `workflow_run.*` family, so the fix was to match on types that start with `workflow_run.`.

**Where we nearly wasted effort.** Once the run finished, we thought it slow, and three proposals came up within minutes: rewrite the prompt, trim the tool list, split the input. None of us had yet looked at the workflow itself. In a dynamic workflow run the agent is the author of the workflow, and a developer can read what it wrote. That reading is the first step, ahead of any change aimed at making a run cheaper, faster or better.

**Actions.**

1. The dashboard now follows `workflow_run.*` events.
2. A proposal to tune cost, speed or quality has to cite the workflow that the agent wrote for the run in question.